While writing a transcript viewer for a public library's catalog-cleanup agent, a developer finds several replies to a single `merge_duplicates` call scattered through the history. He needs a rule for telling the immediate reply from the rest.

Async tools on the Claude Messages API define this by position. The first result of a call is the `tool_result` in the `user` message right after the call. A late result is any later result for the same call, matched by `tool_use_id`.

His viewer can mark the block directly following Claude's `tool_use` as first and every subsequent block with that ID as late. Position doesn't say whether the call has ended: that depends on `status`, where `"running"` leaves the call open and any other result ends it.

Late results require a model that supports async tools, meaning Claude Opus 4.8 or newer, such as `claude-opus-5-6`. An older model returns a 400 error. The request also declares `{ "type": "wait_20261101", "name": "wait" }` in `tools`.